"Do I subtract run by run, or total from total?" asks the maker of a houseplant-care assistant, who graded two Claude prompts on the same questions with repeated runs. Claude Platform's hillclimb eval report does neither. Its v2 state schema defines a `PairedDelta`, computed case by case.

For every case present in both variants, average the variant's reps (repeated runs), average the reference's reps, and subtract the second from the first. Suppose the fern question scored 8 and 6 under the new prompt and 5 and 5 under the baseline: the delta is 7 − 5 = 2. The cactus question, at 9 and 9 against 8 and 10, gives 0. The confidence interval, a Wald CI, is then taken over the list of per-case deltas. A question that only one prompt answered stays out of the calculation.